**When Claude Cowork preps my week, how do I stop it treating a routine check-in the same as my big review, and avoid opening a dozen files to read it all?**

Two phrases in the prompt handle this. Adding "flag the three I most need to prep for" makes Claude commit to a priority call instead of giving every meeting equal weight. Adding "Write it all to a single week-ahead doc" gets you one combined output that you can read top to bottom on Sunday, in place of clicking through a folder of files. Put both at the end of your week-ahead prompt, after the part asking Claude to gather context and draft an agenda for each meeting.